**Is the NetSuite Finance Analyst plugin for Claude a standalone install, or do I need something else first?**

It is not standalone. The NetSuite Finance Analyst plug-in, which is listed in the Claude plugin marketplace on claude.com, requires the NetSuite AI Connector Service. Anyone planning to use the plug-in needs that service as well.

As for what you get, the listing describes the plug-in as providing Director-level finance analysis on live NetSuite data. Its one-line summary reads: "Deliver Director-level finance analysis on live NetSuite data." The NetSuite AI Connector Service is the only prerequisite that the listing names.